**Connecting a mixed Mac and Windows fleet to Box**

An entry under **Managed MCP servers** in the Enterprise Admin Console accepts a single client secret helper script path, yet the script that supplies the Box secret lives at different paths on different systems, such as `/opt/corp/bin/box-mcp-secret` on macOS and `C:\Program Files\Corp\box-mcp-secret.cmd` on Windows. An organization running Claude Desktop on third-party inference on both kinds of device adds one entry per operating system, naming them for example `Box-macOS` and `Box-Windows`.